**Recovering when a newest-first transcript read fails on a huge session**

A Claude Enterprise export that walks a very large local session (one run on a user's machine) with `order=desc` may be refused because a page is too large to read. Do not resend it. Drop both `order` and `page`, allow a client timeout of 5 minutes or more, and read from the oldest message forward:

```bash
curl --fail-with-body -sS \
  "https://api.anthropic.com/v1/compliance/apps/sessions/local/clls_01HxKpLmNoPqRsTuVwXyZaBc/messages" \
  -H "x-api-key: $ANTHROPIC_COMPLIANCE_ACCESS_KEY" \
  -H "anthropic-version: 2026-10-21"
```

The error being handled here is the page-too-large 400 of the Compliance API local session messages endpoint.